Picture a chat app on Claude Haiku 4.5 that offers 2,000 thinking tokens on easy turns and 12,000 on hard ones. Each time the number shifts between requests, the conversation's cached messages miss the prompt cache. Holding one value from the first turn to the last avoids that cause of misses. The value in question is `budget_tokens`, the budget for extended thinking, a deprecated Messages API feature for earlier Claude models.